Daily reviews have been on for a week at a landscaping-estimate product, yet the developer's inbox has stayed empty while results pile up on the server. Nobody ever told the server how to send mail.

Risk detection on a self-hosted Claude Managed Agents server delivers its alerts by email, and that requires configuring the server for email by connecting a mail server. The connection is made once.

With email set up, the developer is notified when a daily check finds high-risk sessions, meaning sessions where an agent did something risky, found a way to do it, or attempted to. A notification also comes when a daily check pauses an agent. That second alert matters because an automatically paused agent stays paused until an administrator resumes it. Setting up email is one of the recommended practices for the feature.